**Q:** The code-reviewer agent in pr-review-toolkit scores issues out of 10 like the test one does, right?

**A:** No, its scale is different. In Anthropic's PR Review Toolkit plugin, the `code-reviewer` agent, which handles general code review for project guidelines, scores issues from 0 to 100. Scores of 91-100 count as critical. The 1-10 scale you have in mind belongs to two other agents in the plugin: `pr-test-analyzer` rates test gaps 1-10, with 10 meaning critical, and `type-design-analyzer` rates four dimensions of type design on a 1-10 scale. An issue that `code-reviewer` scores at 91 or above is therefore a critical one.